**FAQ: sample code, languages and platforms for the SDK browser and computer toolsets**

**Which SDK languages include these toolsets?**
Python and TypeScript. Both the browser toolset class and the computer toolset class are in beta in those two SDKs. They run Claude's browser use tool or computer use tool from SDK code, while you provide the browser or desktop.

**Where do I download `example-browser-provider`?**
It isn't a real provider's package. The TypeScript name `example-browser-provider`, the Python name `example_browser_provider` and the class `ExampleBrowser` all belong to a made-up provider used in Anthropic's examples. Substitute a real provider's package and driver class (the driver is the code that operates the browser), and follow that provider's documentation for setup.

**Is there real driver code that I can read?**
Yes. The anthropics/claude-quickstarts repository on GitHub has an example browser driver in its `browser-toolset` folder: https://github.com/anthropics/claude-quickstarts/tree/main/browser-toolset. It comes in Python and TypeScript versions and controls Chromium through the Chrome DevTools Protocol (CDP).

**Can I ship that quickstart driver?**
It isn't production code. Treat it as an example of how a driver is put together.

**So there are two different "examples"?**
Right. `ExampleBrowser` is a placeholder name to replace. The quickstart driver is actual example code, though not of production quality.

**Do the toolsets require the Claude API?**
No. They are in beta on the Claude API and also on Microsoft Foundry, Amazon Bedrock, Claude Platform on AWS, and Claude Models on Google Cloud in both its Anthropic managed and Google managed forms.

**What changes in code on those platforms?**
The plain `Anthropic()` client in Python, or `new Anthropic()` in TypeScript, calls the Claude API. For another supported platform, create that platform's SDK client instead.